**How a logging loop can run tools by accident**

Code that records every turn of the Claude API's beta Python tool runner might ask for the tool response unconditionally, assuming that it only reads data. That request triggers execution of the tools. The safe pattern checks the stop reason first and exits immediately on anything except `tool_use` or `pause_turn`. The call that must stay behind this check is `runner.generate_tool_call_response()`.

```python
CONTINUING = ("tool_use", "pause_turn")

for stream in runner:
    message = stream.get_final_message()
    if message.stop_reason not in CONTINUING:
        break
    response = runner.generate_tool_call_response()
```